**Review: a draft options table from a Claude API latency search**

A teammate ran a measured latency search, comparing many speed changes (levers) for a Claude API workload on an eval, and submitted these rows for review:

```
Option    | What it moves | Status    | Result: seconds, quality, cost | Note
Caching   | (filled in)   | kept      | faster than last week's run    |
Fast mode | (filled in)   | not tried |                                |
```

**Caching, Result cell.** "Faster than last week's run" compares against the wrong thing. A pass runs several configurations interleaved over the same tasks and always includes the baseline, which is the current setup. Report the ratio to the baseline from the pass in which caching ran, give its interval, and follow it with quality and cost per task.

**Caching, Note cell.** This is empty. It should name the route that measured the lever. For any lever that is a trade, the same cell states what is sacrificed.

**Fast mode, Status cell.** A bare "not tried" is incomplete. Pick the reason from the allowed set: doesn't apply here, not available, already in the baseline, not asked for, small expected gain, above your cost limit, out of budget, or needs an eval.

The teammate explained that fast mode was skipped because it exceeded the cost limit per task, and that the user had never set that limit. The entry should therefore read "above your cost limit", include the price, and state that no extra cost was agreed, since the limit applied was only the default.